The cold-start interview of Anthropic's privacy-legal plugin asks whether the company is mostly a controller, mostly a processor, or both. In the interview's terms, a controller handles its own users' data for its own purposes, and a processor handles customers' data for the customers' purposes. The answer feeds `/dpa-review`, the plugin's skill for reviewing data processing agreements (DPAs), which auto-detects which side of the DPA the user is on and applies the matching half of the playbook.